Before releasing a new build of a C# hotel front-desk assistant, a developer refreshes the acknowledgments file. The project references `Anthropic` and `Anthropic.Mcp`, and she knows the main package becomes Apache 2.0 at 13.0.0, the first version to use Claude API version `2026-10-21`. She looks for a 13.0.0 of the second package as well.

The companion packages have their own numbering. `Anthropic.Bedrock`, `Anthropic.Vertex`, `Anthropic.Foundry`, `Anthropic.Aws`, `Anthropic.GoogleCloud`, and `Anthropic.Mcp` change from the MIT License to the Apache License 2.0 in their own 1.0.0 releases, and their earlier versions remain MIT.

Version 1.0.0 of each one needs version 13.0.0 of `Anthropic`, so she moves `Anthropic.Mcp` to 1.0.0 in the same upgrade and records Apache 2.0 for both entries. No code has to change because of the license.